Match recaps on a football fan site appear live as Claude writes them. The developer wanted to flag recaps that were cut short, so he grabbed the reason from the first event to arrive. It was empty every time, even on recaps that clearly ended mid-sentence.

That is how streaming works on the Claude Messages API. A streamed response arrives as a series of events, and `stop_reason`, the field explaining why generation ended, is `null` in the opening `message_start` event. Reading it there reveals nothing. The value is delivered in the `message_delta` event, and no other event provides it.

The fix is to ignore `message_start` for this purpose and watch for `message_delta`. With the Anthropic Python SDK, the value sits in `event.delta.stop_reason`, and `max_tokens` there means the recap reached the request's output limit.